Which limit is in force, how much usage is left under it, and when does it reset? A Claude API response answers all three questions in its headers. The maximum appears under a `-limit` suffix, the amount left under `-remaining`, and the replenishment time under `-reset`. That trio is repeated for requests, tokens, input tokens and output tokens, which yields names built as `anthropic-ratelimit-requests-*`, `anthropic-ratelimit-tokens-*`, `anthropic-ratelimit-input-tokens-*` and `anthropic-ratelimit-output-tokens-*`.